**Already have a bucket connected to Bedrock?**

Ask AWS whether that Amazon S3 bucket receives Claude Opus 5.6 data. A bucket isn't a prerequisite for your own use of this model to qualify for zero data retention on Amazon Bedrock, but qualifying is no proof that it is active, so have AWS confirm it is on before you rely on it. Separate requirements apply under the Cyber Verification Program. The eligibility that makes this qualification possible is eligibility for Enterprise Frontier Safeguards on Amazon Bedrock.